**`repository_limit_exceeded` and `plugin_limit_exceeded` side by side**

Both of these codes come from the Claude Tag API, which is in beta for Claude Enterprise organizations only, and both have status `400`. `repository_limit_exceeded` applies when a Bundle update adds an entry to a repository list and that list holds more than 1000 entries. `plugin_limit_exceeded` applies when a request adds a plugin and `plugin_ids` contains more than 200 distinct IDs. Each cap concerns a list that the request adds to. The remedy is the same for both codes: resend a list that fits within its limit.